A technical lead comparing models may want more than the price and context window of Claude Haiku 5.5, and ask what safety evaluations it went through and which deployment decisions were made. Pricing tables and the Models API address cost, limits, and capabilities. Safety evaluations and deployment decisions are recorded in a separate document on Anthropic's website, the Claude Haiku 5.5 system card.